**What kind of work goes into a message batch?**

*Beginner question. I've built one thing with the Messages API and another with Managed Agents. Can both kinds of work be bundled up and processed in bulk?*

Only the first kind can. Batch processing on Claude Platform supports the Messages API and is not available for Managed Agents.

A message batch is a collection of Messages requests. Each entry carries a unique `custom_id`, which lets you match results to requests, and a `params` object holding values such as `model`, `max_tokens` and `messages`. Your Messages API project can therefore move to the Message Batches API if it doesn't need immediate responses, cutting costs by 50 percent. Your Managed Agents project has no batch option.